**Last I checked, batching on Opus ran $7.50 per million input tokens. Is that still what I should plan around for Opus 4.7?**

No, that figure belongs to two older models. Claude Opus 4.7 costs $2.50 / MTok input and $12.50 / MTok output in the Message Batches API (MTok is a million tokens), the same price as Claude Opus 4.5, Opus 4.6, Opus 4.8 and Opus 5.

The rate you remember, $7.50 / MTok input and $37.50 / MTok output, is three times higher. It is listed for Claude Opus 4.1, which is retired except on Claude Models on Google Cloud (Google managed) and Bedrock, and for Claude Opus 4, which is retired except on Claude Models on Google Cloud (Google managed).